A manufacturer wants an agent that inspects build logs, with the work carried out on machines that the company runs itself. The developer's draft plan has three lines: create an environment key, launch a ready-made worker with `ant beta:worker`, and connect internal tools over an MCP tunnel.

The company uses Managed Agents on Claude Models on Google Cloud (Anthropic managed), the Claude API operated by Anthropic and reached through a Google Cloud project. Managed Agents works there, but all three lines need to change.

MCP tunnels aren't available on this platform, so the design can't depend on one. Self-hosted workers, which serve self-hosted sandboxes in place of the `cloud` kind, are written by the developer here. The usual steps for environment keys and the pre-built workers don't apply, and `ant beta:worker` isn't supported in the `ant` CLI. The schedule needs time for writing the worker.